A 1099-NEC candidate list showing W-9 status, together with an action list for missing W-9s, is built from reconciled payee-level payment detail. An estimated-payment breakdown, with its due date and a full table of assumptions, is built from year-to-date net income on closed books. Either set or both can be produced, and only figures reconciled in the preceding step may be used. This is tax-season-organizer's job as Step 2 of tax-prep in Anthropic's small-business plugin.